# Does SEP-1319 affect my work with MCP? A guide by role

SEP-1319 is a Model Context Protocol (MCP) proposal, created 2025-08-08 and now Final. It replaces inline payload definitions, where a method such as `tools/call` spells out its whole `params` structure, with standalone named schemas such as `CallToolRequestParams` that the method definition points to. How much it matters depends on what you do with MCP.

**You maintain an MCP client or server that complied with the older, inline structure.** This proposal asks nothing of you. Your implementation also complies with the decoupled structure, since both ways of writing the definitions yield identical JSON payloads.

**You read the MCP specification to learn or implement the protocol.** You are in one of the two groups that the proposal mainly touches. The fields of a request's payload are defined under their own name, so for `tools/call` you look at `CallToolRequestParams` for `name` and `arguments`, while `CallToolRequest` holds the method and a reference.

**You maintain a tool that parses the specification to generate code or documentation.** This is the other mainly affected group. The document is your tool's input and its layout is what changed, so check how the tool handles referenced schemas, even though the messages exchanged at run time are the same as before.

| Your role | Effect of SEP-1319 |
| - | - |
| Maintainer of an already compliant client or server | Stays compliant |
| Developer reading the specification | Primary impact |
| Maintainer of a code or documentation generator that parses the specification | Primary impact |

These answers cover SEP-1319 alone. The proposal records the design as it was accepted, so protocol changes made after it was finalized have to be checked in the current MCP specification and its changelog.